**Regex search that prints only the matched text (TypeScript Agent SDK)**

To show just the matching portion of each line, a search sets `"-o"` to true, which works only together with `output_mode: "content"` (the other modes are `"files_with_matches"` and `"count"`). These fields belong to `Grep`, the ripgrep-based regex search tool:

```typescript
const input: GrepInput = {
  pattern: "TODO\\(\\w+\\)",
  output_mode: "content",
  "-o": true,
};
```

`pattern` is mandatory. Other optional fields are the strings `path`, `glob` and `type`; the booleans `"-i"`, `"-n"` and `multiline`; and the numbers `"-B"`, `"-A"`, `"-C"`, `context`, `head_limit` and `offset`.